A session in Claude Managed Agents is one individual run of an agent, created by the developer's back end. It points to an environment, a sandbox the developer configured beforehand. For a website performance task, that environment might have Lighthouse and Puppeteer pre-installed. A GitHub repository can also be mounted into the session's container, which gives Claude the codebase to work on.